A project lead has built a dashboard with Claude and entered months of figures into it. Before sharing it with the company, he wonders who will see it and what travels along if a coworker copies it.

Two rules on a company's Explore page in Claude apply. Explore is the page where coworkers find shared artifacts, the things people make by describing them to Claude. First, the page only shows each user artifacts that the user can already open.

Second, copies can carry content with them. If a coworker makes their own version of his dashboard, that version may include the original's files and any saved data that the coworker can see. Anthropic therefore advises checking what's there before sharing. The project lead should look through the dashboard's files and saved data, and only then make sure "Show on Explore" is on.